**Mods reported off because of a stale saved value**

Claude Code sometimes treats mods as turned off based on what a previous session saved, which may no longer be current. The wording that identifies this case is `the rollout switch was saved off by an earlier session`. Launching Claude Code refreshes the value. A session that refused a mod for this reason needs Claude Code started again, while someone running `claude plugin test` should start `claude` one time and then repeat the test.